**Zoho Mail connector for Claude: it can send email as me, but only if it has permission, right?**

Right. The Zoho Mail MCP connector, also called the Zoho Mail MCP Server in its Claude marketplace listing, lets AI assistants handle email through natural language. Sending is part of what it offers, with a condition attached. The listing says: "With the required permissions, it can also send and manage emails on behalf of users." So both sending and managing emails on a user's behalf depend on the required permissions being in place. The listing does not spell out what those permissions are called.